**IP allowlisting: what it does and where it works**

IP allowlisting is a beta feature of the Claude API that checks the address a request comes from. After it is turned on, covered endpoints refuse any request from an address that is not on the list. The covered endpoints include the Claude Managed Agents (beta) endpoints for agents, sessions, and vaults. Consider it when your organization's requests leave from fixed public IP addresses that you control. For Managed Agents, it works only on the first-party Claude API.